The sysVI batch-correction reference in the scvi-tools skill (bio-research plugin, `anthropics/knowledge-work-plugins`) begins its evaluation of cross-system integration with a visual check. It draws three UMAP panels side by side with scanpy's `sc.pl.umap`. The first is colored by `system`, the label for the technology a dataset came from. The second is colored by `cell_type`, and the third by expression of a marker gene, which is `CD3D` in the example.

```python
import matplotlib.pyplot as plt

fig, axes = plt.subplots(1, 3, figsize=(15, 4))
sc.pl.umap(adata, color="system", ax=axes[0], show=False, title="By System")
sc.pl.umap(adata, color="cell_type", ax=axes[1], show=False, title="By Cell Type")
sc.pl.umap(adata, color="CD3D", ax=axes[2], show=False, title="CD3D Expression")
plt.tight_layout()
```